The S&P Global funding-digest skill sets a target size for its company universe, the list of companies whose funding rounds are pulled for the digest. It aims for 15–40 companies per sector, counting those that are both resolved and operating. When a digest spans several sectors, the skill notes that the total might reach 50–100+ companies. The stated aim is to keep the universe manageable.